**Should I treat Anthropic's rules about where to put a commerce agent's instructions as permanent, or will they shift?**

Expect the constraints behind them to ease. Anthropic's commerce agents guide, dated September 2, 2026, observes that as models get smarter they also handle longer context, more skills, and more tools. It concludes that "the limits behind today's placement rules loosen with each model generation."

The guide's placement advice as of that date included using skills instead of one subagent per domain, and a starting point of putting anything relevant to a third or more of traffic in the system prompt. It also said that the split between prompt and skills depends on your traffic distribution and on the behavior your evals show.